`ZoomMtg.join()` enters a meeting in Client View, the full-page option of the Zoom Meeting SDK for Web. As shown by the Zoom plugin in Anthropic's knowledge-work-plugins repository, it takes `meetingNumber`, `userName`, `signature`, `userEmail`, `passWord`, and `success` and `error` callbacks. The signature comes from the auth endpoint, the authentication backend that the SDK requires. The key `passWord` has a capital W, while Component View's `client.join()` uses `password`.

```javascript
ZoomMtg.join({
  meetingNumber: '123456789',
  userName: 'User Name',
  signature: signature, // From auth endpoint
  userEmail: 'user@example.com',
  passWord: 'meeting-password',
  success: (res) => {
    console.log('Joined meeting');
  },
  error: (err) => console.error('Join error:', err)
});
```